Signature/auth and web environment are two of the four symptom buckets in the Meeting SDK triage intake of the Zoom plugin for Claude. The signature/auth bucket holds "Invalid signature", "signature expired" and "invalid parameter". The web environment bucket holds "Joining meeting timeout", "organization disabled access", "SharedArrayBuffer" and "gallery view". The intake tells the person triaging a Zoom Meeting SDK problem to pick one bucket.